Assuming that related classes share a folder, a developer on a PHP brewery inventory tool imports everything for a typed Claude reply from `Anthropic\Lib\Attributes`. Only one of the three imports resolves.

The Claude PHP SDK spreads its building blocks for structured outputs, the Claude Platform feature that shapes replies with a JSON schema, over three namespaces. The `Constrained` attribute is in `Anthropic\Lib\Attributes`. The trait `StructuredOutputModelTrait` comes from `Anthropic\Lib\Concerns`. The interface that a model class implements, `StructuredOutputModel`, belongs to `Anthropic\Lib\Contracts`.

```php
use Anthropic\Lib\Attributes\Constrained;
use Anthropic\Lib\Concerns\StructuredOutputModelTrait;
use Anthropic\Lib\Contracts\StructuredOutputModel;

class Keg implements StructuredOutputModel
{
    use StructuredOutputModelTrait;

    #[Constrained(description: 'Volume in liters')]
    public float $volume;
}
```

All three paths begin with `Anthropic\Lib`, and the next segment is the part that changes: `Attributes`, `Concerns` or `Contracts`. The trait appears twice in the file, once as an import at the top and once inside the class body.